**Q: My UMAP plots look better after scVI, but I want numbers. How does Anthropic's bio-research plugin score integration quality?**

The scvi-tools skill in the bio-research plugin (knowledge-work-plugins repository) uses the `scib-metrics` package for quantitative scoring of single-cell RNA-seq integration. You install it with `pip install scib-metrics` and build a `Benchmarker` from `scib_metrics.benchmark`, giving it the batch column, the cell type column and the embeddings stored in `obsm`. The skill's example lists three embeddings: PCA, scVI (unsupervised integration) and scANVI (integration with cell type labels). Calling `bm.benchmark()` runs the evaluation, and `bm.plot_results_table()` displays the results.

```python
# pip install scib-metrics

from scib_metrics.benchmark import Benchmarker

bm = Benchmarker(
    adata,
    batch_key="batch",
    label_key="cell_type",
    embedding_obsm_keys=["X_pca", "X_scVI", "X_scANVI"]
)

bm.benchmark()
bm.plot_results_table()
```